**`HookCallbackMatcher`**

`HookCallbackMatcher` is the hook configuration object of the TypeScript Agent SDK. Only one field is required: `hooks`, an array of `HookCallback` functions. The other three are optional. `matcher` is a string, `timeout` is a number of seconds that applies to all hooks in that matcher, and `onFailure` is `"continue"` or `"block"`.

```typescript
interface HookCallbackMatcher {
  matcher?: string;
  hooks: HookCallback[];
  timeout?: number; // Timeout in seconds for all hooks in this matcher
  onFailure?: "continue" | "block";
}
```